Forcing the model to call a tool is not accepted by Claude Fable 5.2 (`claude-fable-5-2`) on Claude Platform. A request that tries it fails with status 400. When reviewing an integration before pointing it at this model, the field to inspect is `tool_choice`, and the values to look for are type `any` and type `tool`, which together make up forced tool use.